Under organization isolation, a Claude prompt cache is never shared between different organizations. Prompt caching stores a prompt prefix so that later requests can resume from it, and a hit normally depends on the prefix being identical. Identical content is not enough across an organizational boundary: an entry written by one organization cannot be read by another, whatever the two prompts contain.